**Rejected fallback credit retry on the Claude API**

A fallback credit retry is a retry that presents a credit token to the Claude API as part of falling back to another model after a refusal. The API can reject that token. When it does, the recovery pattern is to step down through simpler retries: the application moves from the rejected retry to a simpler one, and continues to still simpler ones as needed.